**Worked example: complete proofs arrive in a /math-proof:siege run**

/math-proof:siege, a skill of Anthropic's math-proof plugin for Claude Code, has a judge sub-agent send queries to independent workers in rounds and track claims in a ledger whose headline claim is tagged [GOAL]. Suppose that two answers from round 3 each hold a complete written proof of the goal, and that no verify query (a query that checks a written proof) has certified either one.

The audit rule applies at the round 4 plan step. A complete proof with fewer than two certifications obliges the round to include the missing verify queries, here two independent ones. The judge picks the more complete proof, say the one in `DIR/round3_q2.answer.md` (DIR is the run directory), and sends both checks against that same chain. A third check is added only if it covers something the two do not.

Each verify query opens with "kind: attempt" and carries the argument verbatim, assembled with the shell instead of retyped or paraphrased:

```
cat DIR/round3_q2.answer.md >> DIR/round4_q1.md
```

It asks for a step-by-step check of every inference and an explicit verdict on whether the chain proves the claim exactly as stated. A positive verdict later becomes a PROVED [AUDIT] line that names the query's locator, round4_q1, and cites the [GOAL] entry by number.

Because a proof is in hand and this judge is not raising the goal, the wave shrinks to those two queries plus at most 2 others that serve the final document, such as the proof of a lemma that was only cited. The judge then rewrites `DIR/notes.md` and replies in under 150 words: concluded or not, the counts of query files and attempt queries, and the target in one sentence.